A managed MCP server is a connector that an administrator deploys to users' devices for Claude Desktop on 3P. It comes in two kinds: a remote server, reached over HTTP or SSE, and a local server, which uses stdio. After deployment, the server shows up in every user's connector list automatically. Users have no way to remove it.